**When skills or Add is missing in Claude.ai**

Skills, or the Add option within it, may not be visible to someone trying to upload the ZIP file for the scVI-Tools skill bundle (`scvi-tools`) in Claude.ai. What to do depends on the plan. A member of a Team or Enterprise plan gets in touch with the team admin. Other individual users search Settings and confirm that the setting is turned on, which is named "Code execution".